A user who asks Claude for a captioned QuickDesign video should see what generation costs, what captioning costs and the sum of the two. For a three-segment video at 1500 credits with subtitles on the final 36 s concatenated cut at 36 credits, the plan shows both amounts and a total of 1536 credits. Keeping `quickdesign video subtitle` on a separate cost line in the plan summary is a requirement of the quickdesign skill, published in the anthropics/claude-plugins-community repository.